*I keep putting off the decision about whether to switch models whenever a new one comes out. Does Code with Claude have a session on how to actually make that call?*

Yes. The Code with Claude session "Picking the right model," listed at claude.com/code-with-claude/session/sf-picking-the-right-model, addresses that decision. Its description reads: "Hands-on techniques for testing and comparing models against your use case, so you can make a confident call each time a new release ships." According to that description, the comparison is run against your own use case, the techniques are practical ones, and the aim is that you can choose with confidence whenever another model is released.